**`SubagentStart` and `SubagentStop` hooks (Claude Agent SDK)**

`SubagentStart` and `SubagentStop` are a pair of hook events in the Claude Agent SDK. Hooks are callbacks that fire at specific points in the agent loop. `SubagentStart` fires when a subagent spawns, and `SubagentStop` fires when a subagent completes. A subagent handles a subtask for the main agent and returns only its final response. The pair is commonly used to track and aggregate the results of parallel tasks, and both the Python and TypeScript SDKs support it.